# Front to Back: A Tour of the Initiation Report

Anthropic's anthropics/financial-services repository includes an initiating-coverage skill in its equity-research plugin, used for reports that begin coverage of a company. Its quality checklist lists the parts of the DOCX report in the order below.

**Page 1.** The header says "INITIATING COVERAGE", not "Company Update". The title states a thesis instead of reacting to an event, as "Strong Q4 Results" would. A rating box gives the rating, price, target price, 52-week range, market cap and EV (enterprise value).

**Page 2.** The Table of Contents.

**Investment Thesis & Risks.** This part takes 3-5 pages.

**Company Overview.** Across 6-12 pages it covers the company description, history and milestones, management bios, products/services detail and the competitive landscape. Bios are written for 3-4 executives, at 300-400 words for each person.

**Financial Analysis & Projections.** At 10-15 pages, it has the largest page range of the listed sections.

**Valuation Analysis.** The allotment is 8-12 pages.

**Assumptions.** Sized in words, it uses 2,000-3,000 of them to document all projection assumptions.

**Scenario Analysis.** This runs 1,500-2,000 words and gives Bull/Base/Bear parameters.

**Appendices.** These include the "Data Sources & References" page, which sits at the end of the report. It lists every source used, sorted into categories such as SEC Filings and Earnings Transcripts, each with a date and, where applicable, a clickable hyperlink.

That closing page supplements citation in the body, which the checklist marks as critical. Figures cite a document name and date, tables cite a document reference, and key statistics have footnotes. A generic "Company data" is not accepted.